`media_type` is the handshake field through which the Zoom plugin's low-level RTMS connection example, in Anthropic's knowledge-work-plugins repository, states the media it wants. Values are combined as flags, with AUDIO equal to 1 and TRANSCRIPT equal to 8:

```javascript
media_type: 9  // AUDIO(1) | TRANSCRIPT(8)
```

A value of 9 therefore requests audio and transcript together in the signaling handshake request (`msg_type: 1`).